The 30-day mark is the reference point for judging server certificate renewal on a Claude Enterprise MCP tunnel that uses a setup token or your own CA. Working renewal holds the expiry date about 30 days away or more. A nearer date, or one already past, means the certificate didn't renew or has expired. A distant date proves nothing yet, so look again once it's under 30 days away. Repeat the check for each install of the stack.